**Team convention memo: `using` directives for Claude code in C# (Anthropic package 13.1.0)**

Our repository follows three rules for files that call the Claude API through the Anthropic C# SDK. They exist because the beta namespace, `Anthropic.Models.Beta.Messages`, applies its `Beta` prefix inconsistently in package 13.1.0.

*Rule 1: never import both message namespaces plainly.* Several beta types keep the bare name: `MessageCreateParams`, `MessageCountTokensParams`, `Speed`, `Display`, `Effort`, and helper unions such as `Tool` and `ContentBlock`. A file that imports `Anthropic.Models.Messages` next to the beta namespace makes those names ambiguous, and the compiler stops with CS0104.

*Rule 2: a file that calls `client.Beta.Messages` imports only the beta namespace.* This is the safest arrangement and should be the default.

*Rule 3: a file that needs both families aliases the non-beta one.*

```csharp
using Anthropic.Models.Beta.Messages;
using NonBeta = Anthropic.Models.Messages;
```

After these two lines, an unqualified `MessageCreateParams` refers to the beta class, and `NonBeta.MessageCreateParams` refers to the other.

Reviewers should also know which names do carry the prefix. Message types and block types have it: `BetaUserMessageParam`, `BetaMessage`, `BetaToolUseBlock`, and all the block param types. The request class is the usual trap, because it is spelled `MessageCreateParams` even on the beta path. The opposite trap is `ContentBlock`: the beta namespace contains a helper union of that name, yet the items of a beta response are `BetaContentBlock`, and loops over `BetaMessage.Content` must be declared with that type.